Quotes that Claude writes out because a prompt told it to are part of the generated output. An application that quotes documents this way might spend less by having the Claude API return the passages in a field that is excluded from the output token count. That field is `cited_text`, provided by the citations feature. Turning citations on adds a small number of input tokens, from system prompt additions and document chunking.